**App preview in Claude Code on desktop**

App preview is a capability of Claude Code on desktop, announced by Anthropic on February 20, 2026. The desktop app can start dev servers (development servers that run the app being built) and display the running app directly in its own interface. From there, Claude views the webapp UI, reads the console logs, catches errors and keeps iterating on the code. As a result, the user does not need to open a browser and describe by hand what appears on screen.